**A teammate told me to "just turn on the refusal fallback middleware" in our Rust service. I've searched the crate and found nothing. Did I miss a feature flag?**

You didn't. Refusal fallback middleware, which would retry a refused request on a fallback model from inside the client, is one of the helpers absent from the beta Anthropic Rust SDK (the `anthropic` crate).

The replacement depends on where you call Claude. If the platform offers the server-side `fallbacks` feature, use that. If the platform doesn't have it, handle the case in your own code: detect the refusal, which appears as `Some(StopReason::Refusal)` in `message.stop_reason`, and send the request again to the fallback model yourself.